Switching an already picked GitHub repository to read-only for a workspace or channel in Claude Tag means removing it first. Clear the repository in that place's **Access** column and click **Save changes**; then reselect it, choose **Read-only** in the menu next to it, and click **Save changes** again. A repository not yet picked needs only the second half of that sequence. These steps happen on the GitHub page, reached through **Claude's connectors > GitHub** under **Claude's access**.